The MCP connector is the part of Claude Managed Agents (beta) through which MCP (Model Context Protocol) servers are declared on an agent. Two kinds of server are supported. One is a remote MCP server that exposes an HTTP endpoint. The other is a private MCP server, which Managed Agents reaches through MCP tunnels. For a private server, the tunnel supplies the connection.